Devon maintains a Linux tool whose test suite starts bubblewrap. When Claude Code runs the suite in its Bash sandbox, that nested bubblewrap needs to create a user namespace. Until now Devon has run those tests by hand in a second terminal.

On Claude Code v2.1.305 or later, on Linux or WSL2, he can allow it by adding this to his user settings file, `~/.claude/settings.json`:

```json
{
  "sandbox": {
    "enabled": true,
    "allowNestedUserNamespaces": true
  }
}
```

An administrator could put the same JSON in managed settings. A project's settings files can't turn the key on, and Claude Code ignores the `true` altogether when `CLAUDE_CODE_SUBPROCESS_ENV_SCRUB` is `1`.

Devon gives up some protection with this change. The key loosens Bash sandboxing, and code from a sandboxed command can end up running outside the sandbox.